An IT administrator supports developers on Macs, Linux workstations and Windows laptops. He notices Claude Code sessions passing notes to each other on one computer and wants to know what each session opens to receive them.

The mechanism is the inbox socket of cross-session messaging. Claude Code binds one for each session that has messaging enabled, and other sessions on the same machine deliver their messages to it. A session started in bare mode is the exception and binds none.

What the socket is depends on the platform. On macOS and Linux, including Linux inside WSL 2, it is a Unix domain socket. On native Windows it is a named pipe. Messaging requires Claude Code v2.1.224 or later on macOS and Linux and v2.1.234 or later on native Windows, and it is on with nothing to enable once a session meets the requirements.